**Describing an MCP server for the Claude Code Base Action**

Defining an MCP server for a GitHub Actions run of Claude Code means stating which command to use, which arguments go with it, and which environment variables it gets. The Claude Code Base Action's format records these as `command`, `args` and `env`. In the README's sample they are `"node"`, `["./server.js"]` and an `API_KEY` variable. That object is stored under the server's name, and the named servers sit inside one top-level key, `mcpServers`. Written compactly, the same shape looks like this:

```json
{"mcpServers":{"server-name":{"command":"node","args":["./server.js"],"env":{"API_KEY":"your-api-key"}}}}
```